# Code review: a shell helper that posts session events to Amazon Bedrock

The script under review posts a file of events to a Claude Managed Agents session on Amazon Bedrock through the beta Send Events endpoint and treats whatever returns as confirmation.

```bash
curl https://bedrock.$AWS_REGION.amazonaws.com/anthropic/v1/sessions/$SESSION_ID/events \
    -H 'Content-Type: application/json' \
    --user "$AWS_ACCESS_KEY_ID:$AWS_SECRET_ACCESS_KEY" \
    -d "$EVENTS_JSON" && echo "applied"
```

**URL and content type: fine.** The host, the path and `Content-Type: application/json` match Anthropic's example request.

**Signing: incomplete.** The reference call uses AWS Signature Version 4, and `--user` is only one of its three parts. Add the other two:

```bash
--aws-sigv4 "aws:amz:$AWS_REGION:bedrock" \
-H "x-amz-security-token: $AWS_SESSION_TOKEN" \
```

**Version headers: absent.** Both are marked optional, but the reference call sets them, and the helper should follow it:

```bash
-H 'anthropic-version: 2026-10-21' \
-H 'anthropic-beta: managed-agents-2026-04-01' \
```

**The word "applied": too strong.** If `$EVENTS_JSON` answers an `agent.mcp_elicitation` event, the response includes a `BetaManagedAgentsBedrockUserMCPElicitationResponseEvent` even when the service ignored that answer. The applied answer, and no other, is found in the session's event list. Print "sent" instead.

**Response fields: unused.** In the example 200 response, a `user.message` returns in `data` with its `type` and `content`, an `id` such as `sevt_011CZkZGPp1iBcp4kaQSihUm` (prefix `sevt_`), a `processed_at` time such as `2026-03-15T10:00:00Z`, and `sent_by`. That last object names an AWS IAM role through `"type": "role_actor"`, an `arn` like `arn:aws:iam::111122223333:role/ExampleRole` and a `role_id` like `AROAEXAMPLEID`. Logging these fields would make a more useful status line.